The `id` and `version` returned for an `agent_with_overrides` session in Claude Managed Agents (beta) identify the base agent, the stored agent that the session was built from. Everything else in the response's `agent` object reflects the configuration after overrides. If the request replaced the model with `claude-opus-5-6`, the object shows that model next to the unchanged base identifiers. A developer can therefore trace the session to its origin even though its settings differ from the stored ones.